**I gave a file a one-day lifetime when I uploaded it to Claude. Can I stretch that to six months now?**

No, for two reasons. Expiration in the Files API is set once, at upload, and cannot be changed afterward. Six months is also outside the allowed range: the `expires_in_seconds` form field, which you include in the upload to make a file expire automatically, takes an integer from 3,600 (1 hour) to 7,776,000 (90 days).

Upload the file again with a longer value, or leave the field out if it should stay until you delete it. Every file response includes `expires_at`, an RFC 3339 timestamp that shows when the file will expire. It is `null` for files uploaded without an expiration.